Customer-managed encryption keys, customer-owned storage, and using models that normally require data retention without retention are the Enterprise Frontier Safeguards features on a Claude API user profile. Their keys are `cmek`, `storage` and `data_retention_exemption`. A key's presence shows that the caller's organization may read the feature, not that it is approved, and its absence is no evidence of inactivity. Anthropic may introduce more features, so code should skip unknown keys. They appear in `programs.efs.features` when the profile is retrieved with no user-profiles beta header.